**Q: I assumed EFS onboarding on Google Cloud was identical for everyone. But in one of our products users never type a prompt, and a separate customer builds Claude into software for its own clients. Same checklist?**

Both situations are special cases for Enterprise Frontier Safeguards (EFS, in beta) on Claude Models on Google Cloud (Google managed). The standard steps are written for a new end customer who uses your product and your bucket, and these two cases bring in further rules.

If an end customer serves Claude to their own customers, follow the customer eligibility rules. If the people who use your product can't prompt the model, follow the rules for those products. Work out which case applies before you begin onboarding.